Read-only connector access in Claude Enterprise lets Claude see a connected application, such as a drive, wiki or ticket tracker, without changing it. It has two benefits. First, it is useful right away, because fetch and search create real value on their own. Second, it avoids the question of what Claude is allowed to change in the organization's systems during the period when the organization is still learning what members actually do with the new reach.